Smarsh Capture helps organizations monitor and retain Claude Enterprise interactions by connecting directly to the Claude Compliance API. The connection provides structured access to Claude conversations, records that are consistent and complete, and support for audit and regulatory response. Organizations use it to support compliance workflows and to govern company-wide adoption of Claude Enterprise.